Restrictions that apply to Covered Models are the one caveat on an otherwise simple answer about data retention when measuring prompts on Claude Platform. The feature that totals a message's input tokens ahead of sending is listed as eligible for zero data retention (ZDR), subject to those restrictions. That feature is token counting, called on the Claude API through `messages/count_tokens`.